Release information for a Zoom SDK upgrade should come from a single RSS feed: the one belonging to the changelog at https://developers.zoom.us/changelog/ once it is filtered to the relevant product and platform. When the feed is hard to find, the fallback is to look for the RSS icon or link on the filtered page and check that its entries cover that same product and platform. These instructions come from the SDK Upgrade Workflow in the partner-built Zoom plugin for Claude, which treats that changelog as canonical.